Bigdata.com's Claude marketplace listing includes six tearsheet tools, a tearsheet being a short summary of key information on one subject. They are `bigdata_company_tearsheet`, `bigdata_country_tearsheet`, `bigdata_etf_tearsheet`, `bigdata_market_tearsheet`, `bigdata_portfolio_tearsheet` and `bigdata_sentiment_tearsheet`. All six names follow one pattern: the prefix `bigdata_`, then the subject of the tearsheet, then the suffix `_tearsheet`.